Intended-early and unintended-early are intent classes in the early reachability audit of the attack-surface-analysis skill, part of the Claude Security plugin for Claude Code. An item is intended-early when its function requires running before the boundary it precedes: identity cannot be checked without parsing the credential, and a session cannot be negotiated without parsing the hello. An item is unintended-early when nothing about its function requires early execution and the reachability follows from dispatch structure, a missing or late guard, or an ordering accident.